Dana runs systems for a newsroom and has penciled in the move to a new company login service for Tuesday at 3 p.m., an hour before the daily deadline. Reporters use Claude heavily at that time, and nobody has been told.

That slot is a poor choice. When a Claude or Claude Console organization with single sign-on (SSO) switches to a different identity provider, the service behind SSO, its users are temporarily signed out. Deleting the old SSO connection signs out everyone with an email address on the organization's verified domains.

Two preparations follow. Dana should notify users in advance that they will be temporarily signed out during the migration, and she should schedule the switch for a low-disruption period, such as the newsroom's quietest hours. Her notice can add that people can sign in through an email link until Require SSO is turned back on.